A museum consortium is building an audio guide that checks opening hours through a function call. One member institution works on Microsoft's cloud, another on Amazon's and a third on Google's, and the lead developer needs to know whether one design can serve them all.

The Claude Messages API tool loop with thinking, in which Claude thinks, calls a tool and receives its result in a second request, has stable status. It is listed as stable on each of these platforms:

- Claude API
- Amazon Bedrock
- Amazon Bedrock (bedrock-runtime)
- Claude Platform on AWS
- Claude Models on Google Cloud (Anthropic managed)
- Claude Models on Google Cloud (Google managed)
- Microsoft Foundry

All three members' clouds appear there. The feature is also ZDR eligible, with the exception that restrictions apply to Covered Models.